**Allow direct messages toggle in Claude Tag**

**Allow direct messages** is a Claude Tag toggle at `claude.ai/admin-settings/claude-tag`, in the dialog that **Edit** on the **Direct messages** row opens. It's on by default, and only an Owner of the Claude organization can change it. Turning it off stops Claude from answering DMs from Slack members without a Claude account on your organization's bill. The effect is wider than those members, because members who have connected a Claude account can't DM Claude either.